**Q: I went looking for a management quotes section in the layout of the S&P Global plugin's earnings preview and couldn't find one. Where do executive quotes go?**

They go directly into the narrative. The earnings-preview-single skill, from the partner-built S&P Global plugin in Anthropic's financial-services repository, tells Claude to weave 3-4 key management quotes from the most recent earnings call into the text, formatted as blockquotes. It explicitly says not to create a "Key Management Quotes" section heading. The quotes are meant to flow naturally and serve as supporting evidence for the points the report is making.